The on-call engineer for a moving company's dispatch tool is paged because the phone panel has crashed. The cause is a handler written to throw an error whenever it meets a notification type that isn't on its list.

The Zoom plugin for Claude covers this in its Smart Embed Event Contract, a reference file in the phone skill. Among its security and resilience practices for Zoom Smart Embed is this line: "Route unknown event types into structured logs, not hard failures." A hard failure is what she just saw, an error that stops the handler.

Her fix is to replace the thrown error in the fallback branch with a structured log entry that records the unrecognized type. Known types such as `zp-call-ended-event` keep being handled, and the log shows her later which unfamiliar types arrived.